A bike parts marketplace lets sellers ask an agent to check a whole catalog for wrong compatibility claims, and the developer worries that the chat will be frozen and unobservable until the check ends. With dynamic workflows in Claude Managed Agents (beta, header `managed-agents-2026-04-01`), that doesn't happen. The agent writes a workflow, a program running many agents, and the server executes it in the background as a workflow run. Meanwhile the agent that wrote it can carry on working or end its turn.

Progress is visible at two levels. Events about the run arrive on the event stream of the session. Each agent taking part in the run also works in a session thread, and the developer can list those threads, read them and stream them. Dynamic workflows need the `multiagent_20261001` type, which Amazon Bedrock doesn't offer.